**Managing versions of a skill in Rust**

*Hi all! My skill exists already, and I'd like to add another version of it, see which versions there are, and remove one I no longer want. What does the Anthropic Rust SDK call these?*

All of that is on the beta client `client.beta().skills().versions()`. To add a version, call `create(VersionCreateParams)`, which sends `POST /v1/skills/{skill_id}/versions` and returns a `BetaSkillVersion`. To see what exists, `list(VersionListParams)` sends `GET` to that same path and returns `Page<BetaSkillVersion>`.

A single version lives at `/v1/skills/{skill_id}/versions/{version}`. `retrieve(VersionRetrieveParams)` sends `GET` there and returns a `BetaSkillVersion`, and `delete(VersionDeleteParams)` sends `DELETE` and returns a `BetaDeletedSkillVersion`.